Priya has twenty minutes between her Contracts and Torts classes. She wants to set up a study assistant, but she has two doubts: will it simply hand her finished answers she can't reproduce on an exam, and will setup eat her whole afternoon?

The law-student plugin in Anthropic's claude-for-legal GitHub repository addresses both in the opening of its setup interview. She runs the cold-start-interview skill:

```
/law-student:cold-start-interview
```

The skill has Claude begin the interview with this script: "I'm going to help you study. Not by giving you answers — by making you work for them. But first I need to know how you work. Ten to fifteen minutes."

So Priya learns at the start that the plugin intends to make her do the reasoning, and that the interview about how she studies should fit inside her break.